**The sign-in request to `auth.claude.com`**

`auth.claude.com` receives the sign-in request that an MCP connector's authorization server makes under the beta sign-in with Claude option. The request asks who the person is, and it follows an authorization code flow with PKCE. The person approves the request there, a code is returned, and the authorization server exchanges that code for a signed ID token. This OpenID Connect exchange takes place inside Claude's own request to the authorization server.